`managed-agents-2026-04-01` is the beta header for Claude Managed Agents tools, the tools that an agent can use within a session. The feature has beta status on each of its three supported platforms: the Claude API, Amazon Bedrock and Claude Platform on AWS. One platform difference applies, as Amazon Bedrock lacks the web fetch and web search tools.